**Capability fields in Claude Code SDK model info**

`supportsEffort`, `supportedEffortLevels` and `supportsAdaptiveThinking` are fields that were added to SDK model info in Claude Code 2.1.49, released February 19, 2026. They were included so that SDK consumers can discover model capabilities from the model info itself.

```
supportsEffort
supportedEffortLevels
supportsAdaptiveThinking
```